**True or false? Six statements about `role: "system"` entries in Claude API messages**

A mid-conversation system message is an entry of the form `{"role": "system", "content": ...}` placed in the `messages` list of a Messages API request. Judge each statement before reading its answer.

1. *Every Claude model accepts one.* False. Support depends on the model, and a model without it answers with HTTP 400 and the text `role 'system' is not supported on this model`.

2. *A beta header switches the feature on.* False. On a supporting model, the regular `client.messages.create` call of the Python SDK is all that is required, and no beta header is involved.

3. *It speaks with the operator's authority.* True on supporting models. This suits mode switches, for instance "Terse mode enabled - keep responses under 40 words.", and also state that the application injects.

4. *It can open the list.* False. The slot `messages[0]` is closed to it.

5. *It can sit after any `assistant` message.* False. Its predecessor is either a user message or an `assistant` message whose ending is server-tool use. Other assistant messages do not qualify.

6. *A user message may come directly after it.* False. Two arrangements are allowed: the system entry closes the list, or an `assistant` turn comes next.

As a final check, take the role order user, system, assistant, user, system. The first system entry has a user message before it and an assistant turn after it. The second has a user message before it and nothing after it. Both placements are valid.